An HTTP 500 from a service behind one of your client tools can be passed straight into the Claude API conversation, which lets Claude retry the tool or tell the user about the outage. Put the thrown error's message where the tool output would go, and match the failed call by its ID:

```json
{
  "role": "user",
  "content": [
    {
      "type": "tool_result",
      "tool_use_id": "toolu_01A09q90qw90lq917835lq9",
      "content": "ConnectionError: the weather service API is not available (HTTP 500)",
      "is_error": true
    }
  ]
}
```

The field that identifies this `tool_result` block as a failure is `is_error`.